Nobody told Lena, a contractor on a mobile banking app, what kind of secret the platform team had sent her. She put it in `ANTHROPIC_AUTH_TOKEN`, sent a one-token test request to the company proxy, and got `401`.

In the direct test of a Claude Code LLM gateway, `401` means the credential was rejected. Because Lena guessed between the two credential variables, the next step is to switch to the other one and re-export:

```bash
export ANTHROPIC_API_KEY=sk-gateway-key
```

In her Bash test command she also replaces the `Authorization` header with `x-api-key: $ANTHROPIC_API_KEY`. The advice works in both directions: someone who guessed `ANTHROPIC_API_KEY` and received `401` switches to `ANTHROPIC_AUTH_TOKEN`, which travels as `Authorization: Bearer`.